**Claude Tag beyond incidents**

Claude Tag (public beta, currently available in Slack) picks up more than incidents. Tagged on a ticket over MCP (Model Context Protocol) or asked in the channel, Claude triages the work the same way. A small, well-bounded fix arrives as a pull request through the review gate. Anything larger is written up as intent.md, the planning file for Stage 1 (Plan) of the AI-native SDLC playbook, at which point the loop starts feeding itself.